**Q: Which files does the productivity plugin look for when I run `/start`?**

A: As its first step, the `start` skill in Anthropic's productivity plugin (anthropics/knowledge-work-plugins) tells Claude to check the working directory for four items:

- `TASKS.md`, the task list
- `CLAUDE.md`, the working memory
- `memory/`, the deep memory directory
- `dashboard.html`, the visual UI

What Claude finds decides the next steps. The skill has Claude create `TASKS.md` and `dashboard.html` when they are missing, and it treats the absence of `CLAUDE.md` and `memory/` as a fresh setup that calls for the memory bootstrap workflow.